To let a governed Claude request go ahead, an AI security server answers Anthropic with this small JSON object:

```json
{"action": "allow"}
```

To reject the request, the server denies it and puts the explanation meant for the user in `deny_reason`. Either answer has to arrive inside the timeout that the Claude Enterprise organization has configured, which is 5 seconds unless changed. Inference hooks call this answer the verdict.